**Avoiding a partial migration caused by an old Claude Desktop release**

When a device runs an older Claude Desktop release at the time it migrates to the Enterprise Admin Console, fewer items come across, and installing a newer release later recovers few of them or none at all. Administrators prevent this by updating devices ahead of the migration. The version to install is Claude Desktop 5.11492.0 or later.